**Which permissions does the IAM principal need before a self-hosted Claude worker can run on AWS? Exact names, please.**

For a Claude Managed Agents (beta) self-hosted sandbox on Claude Platform on AWS, the IAM principal that your worker runs as needs two things. The worker is the process on your infrastructure that claims sessions and executes tool calls.

First, attach the managed policy `AnthropicSelfHostedEnvironmentAccess`. Second, write a policy of your own that grants both of these AWS Security Token Service (AWS STS) actions:

```text
sts:GetWebIdentityToken
sts:TagGetWebIdentityToken
```

Stopping after the managed policy leaves the setup incomplete, and so does granting only one of the two STS actions.